**Is a group name a safe key for an Inference hooks rule?**

*We've matched on the name "Finance" for months in our verdict server. An admin now wants to rename that group, and a colleague says there might be a second "Finance" too. Will our rule cope?*

Both changes affect it. With Inference hooks, a Claude Enterprise feature, your AI security server sees each of the user's groups in `actor.groups` as an object with a `name`. Those names aren't unique, and they can change.

If two groups are both called "Finance", a rule matching that name covers the members of each. If the admin renames your group, the rule no longer applies to it. Update the rule when the rename happens, and check whether another group shares the name you match.